An incoming on-call engineer was absent for the whole previous shift, and the weekly handoff is all the context they get. A narrative of events with no "start here" is, by one instruction file's measure, a diary rather than a handoff; the document should hand over work the reader can begin. That standard comes from the `handoff` skill of Anthropic's On-Call Kit (anthropics/oncall-kit), which points Claude to the standing rules in `CLAUDE.md`, especially rules 10 and 11: fresh reader, lead with what to do.